**How do I set up automatic credit top-ups in the Claude Console? Will it charge me the moment I turn it on?**

The feature is called auto-reload. On the Billing page, find the Credit balance section and click "Set up auto-reload," or "Manage auto-reload" if it's already on. Enter the balance that triggers a purchase in "When credit balance reaches" and the target in "Bring credit balance back up to." Finish with "Turn on," or "Update" for existing settings.

An immediate charge happens if your balance is already at or below the minimum you entered. The button then reads "Turn on and purchase" or "Update and purchase," and you're charged right away to bring the balance up to the target, plus applicable taxes.